**Turning Claude into a specialist for a role, team, and company**

A person who wants Claude to act as a specialist for their own role, their team, and their company can gather the relevant skills, connectors, slash commands, and sub-agents into one package. Any of those four kinds of component can go in. In Cowork, Anthropic's product for handing Claude a goal and getting finished work back, that package is called a plugin, and Anthropic announced support for plugins as an addition to Cowork.